# Choosing a name for a distributed Claude Code command: a decision guide

A slash command shipped through a marketplace sits alongside commands from other plugins, so its name can collide with theirs. The marketplace-considerations reference in the command-development skill of the plugin-dev plugin (in the anthropics/claude-plugins-official repository) advises namespacing commands to avoid such collisions. The decisions below follow that reference.

**Decision 1: which naming pattern?** Three approaches are listed:

- A plugin prefix, as in `/plugin-command`
- A category, as in `/category-command`
- A verb and a noun, as in `/verb-noun`

The namespacing template chooses the plugin-name prefix and gives its reasoning as "Clearest ownership, least likely to conflict".

**Decision 2: which candidate name?** The reference weighs three qualities: discoverability (the purpose is clear), brevity (the name is easy to type) and uniqueness (conflicts are unlikely). Its illustrative example applies them to a deployment command.

| Candidate | Verdict |
|---|---|
| `/deploy` | Too generic, likely conflicts |
| `/app-deploy` | Less intuitive ordering |
| `/my-plugin-deploy` | Too verbose |
| `/deploy-app` | Chosen |

The recommendation is to record this reasoning in an HTML comment in the command file, listing the rejected alternatives and showing how the final name balances the three qualities.

**Decision 3: what goes in the description?** For marketplace discovery, the `description` field in the command's YAML frontmatter (the settings block between `---` lines at the top of the file) should be descriptive. The good example reads:

```markdown
---
description: Review pull request with security and quality checks
---
```

The counterexample, labeled a vague description, is "Do the thing".